The insider trading policy block of the cold-start-interview skill, part of the Public Company module in Anthropic's corporate-legal plugin, contains three questions. One asks when the company's trading windows are open relative to earnings. Another asks who falls under pre-clearance requirements, whether all officers and directors or a broader list. The last asks what process applies if a blackout exception is ever needed.